The Product Counsel plugin (`product-legal`) in Anthropic's claude-for-legal GitHub repository handles product legal workflows, including launch review and marketing claims review. Some of its features refer to external integrations of five kinds: document management, launch trackers, eDiscovery, case management and regulatory feeds. None of these integrations is bundled with the plugin, so installing `product-legal` does not by itself supply them.